**Island and the Claude Compliance API**

Island's integration with Anthropic's Claude Compliance API gives security and compliance teams visibility into every Claude session, whether user-driven or autonomous. It covers conversation topics and tool, model, and skill usage. It also offers continuously enriched detection of sensitive-data exposure and policy violations, which supports posture assessment and anomaly detection. The Compliance API is available to Claude Enterprise plans and Claude Platform customers, though conversation content is not available through it for Claude Platform.